**`onInMeeting()` in the Zoom plugin's Windows share capture example**

`onInMeeting(IMeetingService*)` is the setup function of the Windows Meeting SDK screen share capture example in the partner-built Zoom plugin (repository anthropics/knowledge-work-plugins). It calls `initializeShareCapture()`, then builds a `MeetingShareCtrlEventListener`, the example's own class for share events, with one callback that starts capture and one that stops it. `SetEvent()` registers that listener on the `IMeetingShareController`, held in `g_shareController`.

```cpp
initializeShareCapture(meetingService);

g_shareEventListener = new MeetingShareCtrlEventListener(
    // On share started
    [](unsigned int userId) {
        std::cout << "Starting capture for user " << userId << std::endl;
        startShareCapture();
    },
    // On share stopped
    []() {
        std::cout << "Stopping capture" << std::endl;
        stopShareCapture();
    }
);

g_shareController->SetEvent(g_shareEventListener);
```